A pause in Claude Managed Agents stops a flagged agent while an administrator fixes what risk detection found. All running sessions of the agent stop, and new sessions are blocked. The pause also ends the sandboxes of all the agent's sessions, not only the running ones. That last effect outlasts the pause, because resuming the agent doesn't bring those sandboxes back.